# Questions and answers: headers and sign-in for Claude Code with an LLM gateway

**Which header carries the key Claude Code sends to the gateway?**
That depends on the variable. A static key in `ANTHROPIC_AUTH_TOKEN` travels as `Authorization: Bearer`, and one in `ANTHROPIC_API_KEY` travels as `x-api-key`. The third choice, `apiKeyHelper`, runs a command to fetch the key. A rollout includes one of the three unless developers sign in with their company accounts.

**How do we enable company-account sign-in?**
Use the `inferenceIdpOidc` setting, available from Claude Code v2.1.347. It fits organizations that distribute configuration through managed settings and whose gateway accepts tokens from their identity provider.

**Our gateway rejects calls that lack a tenant header. What adds one?**
`ANTHROPIC_CUSTOM_HEADERS` puts extra HTTP headers on every API request from Claude Code. It covers required routing headers too.

**Can the gateway tell different kinds of requests apart?**
Yes, if it reads the gateway hint headers. `CLAUDE_CODE_GATEWAY_HINT_HEADERS` makes Claude Code send them, and they classify each request for the gateway's routing and scheduling decisions. The minimum version is Claude Code v2.1.273.

**The upstream behind our gateway refuses beta fields. Can Claude Code stop sending them?**
Set `CLAUDE_CODE_DISABLE_EXPERIMENTAL_BETAS`, and Claude Code leaves out pre-release capability headers and body fields. Include it when the gateway forwards to an Amazon Bedrock or Google Cloud's Agent Platform upstream that rejects beta fields.

**Which of these have version requirements?**
Two do: company-account sign-in through `inferenceIdpOidc` needs v2.1.347 or later, and hint headers through `CLAUDE_CODE_GATEWAY_HINT_HEADERS` need v2.1.273 or later.